**My Rust chat loop has always saved just the reply text into the history. I assume that still works now that I've turned on the Claude API's compaction beta?**

It doesn't. `message.text()` gives you the text only, so a history built from it loses the compaction blocks in the response. With compaction on (beta header `compact-2026-01-12`, called through `client.beta().messages()`), append the whole response using `add_message`, which keeps those blocks:

```rust
let message = client.beta().messages().create(&params).await?;
println!("{}", message.text());
params = params.add_message(message);
```

In this snippet, `client` is your `anthropic::Client` and `params` is the beta `MessageCreateParams`, declared with `let mut` so it can be reassigned. Calling `message.text()` for display is fine. The Rust SDK's general rule for history still applies: don't add a reply that is empty, refused or cut off in a tool call.